The Zoho Projects plugin for Claude covers phases, one of the five kinds of Zoho Projects objects it handles, with five MCP (Model Context Protocol) tools:

- `getPhases`
- `getProjectPhases`
- `getPhaseDetail`
- `createPhase`
- `updatePhase`

Three are retrieval tools, one creates a phase and one updates a phase. The name `getPhaseDetail` ends in the singular "Detail", unlike the plugin's `getProjectDetails`, `getTaskDetails`, `getTaskListDetails` and `getPortalDetails`.